**If I ask for a poster for my event, will the philosophy document that the canvas-design skill produces describe my event? And how long does it run?**

It should not describe the event. Anthropic's canvas-design skill instructs Claude to keep the design philosophy generic and to leave out the intention of the art, as if the document could be used anywhere. On length, the instruction is 4-6 paragraphs of poetic design philosophy that bring the core vision together, with no point repeated. Claude outputs the philosophy as a .md file. Your topic enters later, when Claude draws a subtle reference from your request and works it into the artwork.